**Operator-only instruction files in system messages**

An instruction file that only the operator controls can be sent to Claude in a system message. The application loads it once and appends each updated version, leaving earlier versions in the Claude API conversation. Other files have other homes. One that the user expects Claude to follow can go in a user message. Text that other people can edit, and that the user wouldn't expect Claude to trust, is confined to a `tool_result` block, the block that returns tool output. System messages require a Claude model that accepts them.